A Zoom integration that needs a live transcript or real-time media should turn to the `rtms` skill at `../rtms/SKILL.md`. One that needs stronger webhook verification uses `webhooks` at `../webhooks/SKILL.md`, and one that needs routing across products uses `general` at `../general/SKILL.md`. These three referrals are made by `scribe`, the skill for Zoom AI Services Scribe in the partner-built Zoom plugin within the anthropics/knowledge-work-plugins GitHub repository.